**For Claude Opus 5.6, does it matter which flavor of Google Cloud I'm on if I want fast output?**

That depends on the API you use. Through the Messages API, fast mode (up to 2.5x higher output tokens per second) is available for Claude Opus 5.6 on both Claude Models on Google Cloud (Anthropic managed) and Claude Models on Google Cloud (Google managed). Set `speed: "fast"` on the request in either case.

With Managed Agents, the choice matters: only the Anthropic managed platform lists fast mode for Claude Opus 5.6, enabled with `speed: "fast"` on the agent's model object. Outside Google Cloud, neither the Claude API nor Microsoft Foundry lists fast mode for this model. Note that Google Cloud sets the fast mode prices on the Google managed platform.